Aiko, a freelance developer, has a brand-new workspace. She opens the project folder looking for the script that creates an agent, as in other quickstarts, and finds none. Is something missing?

Nothing is. The TypeScript MCP server for Claude Managed Agents (`managed-agents/mcp-server-typescript` in anthropics/claude-quickstarts) creates no agents. It has no `agents/` directory and no `setup.sh`, because it drives the agents already in the workspace. The only resource it creates is the environment that sessions boot from, defined in `environment.yaml`.

Since Aiko's workspace has no agents yet, she has to add some first. She goes to a sibling quickstart, such as `../slack` or `../chat-sdk`, and runs its script there:

```bash
./agents/setup.sh
```

After that, the MCP server has an agent to list and to start sessions with.